For `name`, one of the required YAML frontmatter fields in an Agent Skill's `SKILL.md` file, the permitted alphabet is small: lowercase letters, numbers and hyphens. A value such as `sales-report-2` uses only those characters, while `SalesReport` fails on its capitals and `sales.report` fails on its period. Reserved words are also barred from the field. The remaining rules cap `name` at 64 characters and forbid XML tags.